**Q: Did I break something? My export job was still marked running, and `claude-opus-5-6` wrote a short note to the user and stopped. No `wait`, no tool call at all.**

Nothing is broken. With async tools on the Claude Messages API, where a slow call is first answered with `status: "running"`, Claude may have something to tell the user before the result arrives. It says it and ends its turn with no tool call. That response is normal, and it doesn't end the work: the export call stays open. Keep the job going, and when it finishes, send its final `tool_result` for the same `tool_use_id` in a new `user` message.